**Learning to test and grade prompts for Claude**

To learn how to evaluate a prompt, a developer can follow Claude Academy lessons that walk through a typical evaluation (eval) workflow, show how to generate test datasets and then run the eval. Two grading approaches each get a lesson: model-based grading first, then code-based grading. These lessons make up the "Prompt evaluation" module, which sits between the API access module and the prompt engineering module in the course "Building with the Claude API."